# Worked example: testing two new connections in Claude Tag

Devon administers Claude Tag, Claude's presence in Slack, for a company on an Enterprise plan. He has just connected a data warehouse using an account that belongs to Claude, and he has granted Claude a GitHub repository.

His first attempt is in a thread from the previous day, and Claude answers "I can't reach…". The thread predates the connection, so Claude was never told about the new connector. The remedy is a fresh thread, where he asks:

```text
@Claude what can you access from this channel?
```

The reply lists tools, but the warehouse is not among them. Devon opens `claude.ai/admin-settings/claude-tag` and selects the **Claude's connectors** tab under **Claude's access**. Had the warehouse been absent from the tab, he would have connected it again. It is present, so he opens its page to check that it applies to the channel where he asked. It doesn't, and he corrects that.

In another new thread the warehouse appears in the list. Devon then asks for something small that a read-only account can do, a row count from one table, and Claude returns the number. One condition remains: he opens the warehouse's audit log and finds the request recorded under Claude's account. With other tools the small request would differ, such as the five most recent issues from an issue tracker, the newest open support tickets, or a file found by name in a document store.

GitHub has its own test, aimed at a granted repository:

```text
@Claude list the open pull requests in your-org/your-repo and who each one is waiting on
```

Claude lists the pull requests, which passes the check.